**Q: Voice dictation in the Claude Code VS Code extension quit while I was thinking. Is it broken, and did I lose what I said?**

It probably isn't broken, and your words are safe. Dictation in the VS Code extension stops by itself in two cases: when 15 seconds go by without recognized speech, and when it reaches its 2-minute limit. A long pause to think fits the first case. The text dictated up to that point is kept. Claude Code 2.1.307 (October 21, 2026) added a notice on the microphone button for exactly this moment: it says why dictation stopped and confirms that the text so far is kept.